**`auto` as the basis for alternatives to forced tool use**

The `auto` type of `tool_choice` in the Claude Messages API lets Claude determine whether to call a tool. It works on every Claude model, and it lets Claude think or explain before making the call. Each alternative to forced tool use (the `any` and `tool` types) begins by leaving `tool_choice` at this setting:

```json
{"type": "auto"}
```

From there, the approach depends on the goal: ask for a specific tool in a `user` message, use strict tool use for schema-matching inputs, or use structured outputs for a fixed JSON response shape.